**My Claude Code mod lists another mod as a dependency. That means the dependency's hooks fire first, right?**

It's the reverse. Among the Claude Code mods you install, a mod runs before the mods named under `dependencies` in its manifest, so yours sees a shared event ahead of the mod it depends on.

Inside a single module, the rule is registration order: hooks run in the order that `register` called `on`. With these two calls in one module, the first hook runs first:

```javascript
on('tool.call', async ($, e, next) => {
  $.ui.log('first: ' + e.tool)
  return next(e)
})

on('tool.call', async ($, e, next) => {
  $.ui.log('second: ' + e.tool)
  return next(e)
})
```